Reviewers tracing what passed through a connector during a Claude session on a user's machine may find less than the full text next to the call. On the request side they get only a pointer to a file in `input`; on the result side, a saved result offers a path plus a brief preview. The Claude Compliance API (Claude Enterprise organizations only) behaves this way in local session transcripts whenever the content is connector text kept in a file.